**Test plan: client-side refusal fallbacks in a multi-provider PHP help desk bot**

The bot reaches Claude through several clients of the Anthropic PHP SDK. Where a provider has no server-side fallback support, it relies on `RefusalFallbackMiddleware`, which retries a refused `->beta->messages` call on another model. These cases verify the wiring.

**Case 1: the middleware is registered on the client.** Assert that the client's options contain the entry below, and that the model string is the provider's own ID for the fallback model.

```php
use Anthropic\Lib\Middleware\RefusalFallbackMiddleware;

$clientOptions = ['middleware' => [new RefusalFallbackMiddleware([['model' => 'claude-opus-4-8']])]];
// handed to the client as requestOptions: $clientOptions
```

**Case 2: state is passed.** Registration is half of the setup. Assert that the conversation's `BetaFallbackState`, the middleware's state object, is sent under the `fallbackState` key.

```php
use Anthropic\Lib\Middleware\BetaFallbackState;

$state = new BetaFallbackState();
// sent as requestOptions: ['fallbackState' => $state]
```

**Case 3: one ticket thread, one state.** Send two turns in the same thread and assert that both use the identical instance.

**Case 4: separate threads, separate states.** Open two threads and assert that their instances differ, since the object is scoped to a conversation.

**Case 5: Bedrock and Foundry use the bot's own retry.** Through at least SDK 1.22.0, `MantleClient` for Amazon Bedrock and `Foundry\Client` for Microsoft Foundry expose no `->beta`, which leaves the middleware nothing to retry. Stub a response whose `stopReason` is `'refusal'` and assert that application code issues the second request.